Daniel supports a help desk application and has been patching templates with string replacement in his own code: he takes the instruction text, searches for a placeholder, and swaps in a document ID. It breaks whenever someone rewords the template.

MCP (Model Context Protocol) prompts handle this on the server side. When an MCP client requests a specific prompt, the arguments it provides are passed as keyword arguments to the server's prompt function, and that function uses them to customize the prompt content. If the server has a "format" prompt that expects a `doc_id` parameter, Daniel's Python client sends the value along and it gets interpolated into the prompt text:

```python
async def get_prompt(self, prompt_name, args: dict[str, str]):
    result = await self.session().get_prompt(prompt_name, args)
    return result.messages
```

Here `prompt_name` is `"format"` and `args` is something like `{"doc_id": "ticket-notes"}`.